**Getting past a single request's output limit with prefill**

A developer who wants output longer than one request's `max_tokens` allows can, on legacy Claude Haiku 4.5, return the unfinished text to the model as the final assistant message and let it carry on. That technique is called prefill. No current model accepts it, Claude Haiku 5.5 included, and each responds with a 400, so the working example has to use the model ID `claude-haiku-4-5`. The example is the Claude Cookbook notebook "Sampling responses from Claude beyond the max tokens limit", which Anthropic published on May 8, 2024.